A correctly signed Claude Tag identity token can still come from another organization. Under Federated agent access, a single issuer signs tokens for all Claude Tag organizations, so passing the issuer and signature checks proves Anthropic's authorship and nothing about ownership. What ties a token to one organization is its `sub` claim or its `tenant` claim, and a verifier must always inspect one of them. That shared issuer appears in the `iss` claim as `https://identity.anthropic.com/agents`, compared exactly and without dropping `/agents`.